**Designing a raw schema to extract contact details with the Claude API**

An email says that John Smith (john@example.com) is interested in the Enterprise plan and wants a demo. The goal is a JSON object with three strings and one true-or-false flag. With structured outputs, which hold Claude's reply to a supplied schema, that shape is described as an object whose `properties` define the four fields, whose `required` list names each of them, and whose `additionalProperties` is `false`, a setting needed on every object.

```json
{
  "output_config": {
    "format": {
      "type": "json_schema",
      "schema": {
        "type": "object",
        "properties": {
          "name": {"type": "string"},
          "email": {"type": "string"},
          "plan_interest": {"type": "string"},
          "demo_requested": {"type": "boolean"}
        },
        "required": ["name", "email", "plan_interest", "demo_requested"],
        "additionalProperties": false
      }
    }
  }
}
```